Developers using the Anthropic TypeScript SDK don't need to state the Claude API version themselves, because the SDK supplies the one that matches its own major version. Replacing that value for one call is possible, though the SDK's types might then be wrong and its behavior might be unexpected or undefined. The value travels in the `anthropic-version` header. To change it, pass `{ headers: { "anthropic-version": "My-Custom-Value" } }` as the second argument to `client.messages.create()`.